**Create Bundle Credential (Claude Tag, beta Organization API)**

Create Bundle Credential adds a credential to a Claude Tag Bundle through Anthropic's beta Organization API.

```
POST /v1/organizations/claude_tag/bundles/{bundle_id}/credentials
```

Once the credential is added, sessions that use the Bundle can reach the credential's hosts and paths with any HTTP method, and Claude Tag adds the credential to those requests. In an Anthropic-hosted environment this has limits: it does not apply to Claude's fetch tool, nor to API requests and Git operations on GitHub.